Hume AI sees personalization as key to building trust in AI, according to Anthropic's case study of the company. Founder Alan Cowen said, "People will need their own personal AIs," and argued that these should have recognizable voices. His reasoning was, "You recognize this AI as your personal AI based on its voice, and there's a big psychological impact of that."